**Where the Claude Cookbook RAG guide keeps its test questions**

Testing a retrieval augmented generation (RAG) pipeline needs questions paired with the passages that should be found and the answers that should result. The Claude Cookbook's RAG guide (published July 2, 2024) supplies 100 such records. Every record carries an `id`, a `question`, a `correct_answer` that serves as ground truth, and `correct_chunks`, a list of anchored documentation URLs that mark the expected retrieval results. One record's list looks like this:

```json
"correct_chunks": [
  "https://docs.claude.com/en/docs/build-with-claude/embeddings#before-implementing-embeddings",
  "https://docs.claude.com/en/docs/build-with-claude/embeddings#how-to-get-embeddings-with-anthropic"
]
```

All of the records are stored in `evaluation/docs_evaluation_dataset.json`.